Citations marked `verify` carry higher fabrication risk and should be checked first, according to Anthropic's employment-legal plugin. Two tags carry that mark: `[web search — verify]` for web results and `[model knowledge — verify]` for citations recalled from training data. Material from a legal research connector is labeled `[Westlaw]`, `[CourtListener]` or the MCP tool name, and attorney-supplied material is labeled `[user provided]`. Each classification test, statute, regulation or case needs a tag, and tags may never be stripped or collapsed. Claude receives these instructions from the plugin's worker-classification skill.